**I keep hunting for a way to hand `ant` a whole list of tools when creating an agent. Am I supposed to build the array by hand?**

The `ant` CLI for the Claude API builds the array from repeated flags. Every `--tool` on `ant beta:agents create` appends one element:

```bash
ant beta:agents create \
  --name "Research Agent" \
  --model '{id: claude-opus-5-6}' \
  --tool '{type: agent_toolset_20260401}' \
  --tool '{type: custom, name: search_docs, description: Search the documentation, input_schema: {type: object, properties: {query: {type: string}}}}'
```

The result has two entries: `agent_toolset_20260401` and a custom tool called `search_docs`, whose `input_schema` describes an object with a string property named `query`. The `--event` flag repeats in the same way, one element per use. Agents are in beta, which is why the command starts with `beta:`.